**Why a new Claude Desktop install goes to claude.ai instead of Claude for Government**

Out of the box, Claude Desktop talks to claude.ai, not to an agency's Claude for Government deployment. The agency's settings are not part of a fresh install; they reach the app at sign-in. What redirects the app from claude.ai to Claude for Government, so that this sign-in can happen, is the bootstrap address.